"Does it ever use the tool I gave it?" wonders a developer building a warranty-claims agent for a power tool brand. His plan is a throwaway command-line script that opens a conversation and dumps everything the agent does to the terminal.

The Claude Console already includes this as an inline session runner for Claude Managed Agents. After configuring the agent in the Console agent builder, which is in beta, he starts a test session directly, sends messages such as a sample claim about a broken drill, and watches the event stream, the live record of what happens in the session. All of it stays on the same page as the configuration. The runner is the fastest way to check that the system prompt and tool selection produce the expected behavior, so the throwaway script never has to be written.